A connection opened with the experimental `mcpdo` client stays available after the command that opened it has finished, because a separate local process keeps the link to the Model Context Protocol (MCP) server. Nobody starts this background daemon manually: `mcpdo` brings it up when needed and stops it after its final connection closes. The daemon is called `mcpdod`.